The `dependencies` field in a Claude skill's skill.md file lists the software packages that the skill requires. It is optional metadata, unlike `name` and `description`, which every skill must have in its YAML frontmatter. A skill that relies on Python and pandas could declare them this way:

```yaml
dependencies: python>=3.8, pandas>=1.5.0
```